Amara administers her company's internal tools, and the revenue team has asked her to adapt a Claude plugin to their setup. Before she changes anything, she wants to know how the plugin hooks into a scheduling tool and how it refers to the tools it uses.

The plugin is the partner-built Common Room plugin in the anthropics/knowledge-work-plugins repository, and its file for customization is `CONNECTORS.md`. That file gives details on two subjects: the calendar connector, and how tool references work.

The calendar connector is an optional part of the plugin. When connected, it enables automatic meeting lookup in the `call-prep` and `weekly-prep-brief` skills, and when it isn't connected, both skills ask the user for meeting details. Amara opens `CONNECTORS.md` first, since both of her questions match the subjects it covers.